**Q: I do maritime work and none of the categories in the litigation-legal setup describe it. Must I just pick the nearest one?**

No. Maritime is among the practices that the `/cold-start-interview` skill in anthropics/claude-for-legal names as not fitting its options, along with international arbitration, public international law, amicus-only, academic consulting, pro bono panel, tribal court and military justice.

In such cases the skill tells Claude to invite a description in your own words: what you do, who for, which jurisdictions and forums, and what the work looks like. Claude is then to build the profile from that description and flag which template fields were filled, adapted, or left empty because they don't apply. The skill's stated reason: "A profile built from a forced fit is worse than a sparse profile built from what's actually true."